**Allowed and disallowed wording for small-business plugin skills**

Anthropic's small-business plugin treats connectors in the same category, such as two accounting ledgers, as peers. Its connector-neutrality file turns that rule into guidance on how skills are worded.

*Labels.* A skill names what is connected. It does not call any same-category connector the default, the primary, the one that takes precedence, the fallback vendor, the alternate or the lesser path.

*Limits.* The file contrasts two sentences. "This connector has no bill-write path, so the entries are exported for keying in" states a capability and is the kind to write. "Xero is read-only here, better if QuickBooks is mid-migration" is a ranking. A real limit, such as MYOB holding no cash balance, gets one line on what the connector cannot do and what the skill does instead, with no other vendor brought in for comparison.

*Costs.* Lead-data connectors charge credits per enriched row. A skill using one gives the row count and asks once per run before enriching. The file classes this as an approval gate and not a ranking.

*Vendor notes.* A file like `shared/quickbooks-report-traps.md` records the real behaviour of one connector and is allowed. Such notes are labelled as connector-specific, and sibling files are added for other connectors as their traps are found.

*Examples.* A transcript may show QuickBooks as the owner's tool in use. Advising "let's connect QuickBooks first" is not allowed.

*Names.* Text shown to the owner uses the product name, "Trello," and never Cowork's plugin registration name `small-business:trello`. The `Connected tools` line in the business context also holds product names only, so that a later skill never inherits a registration name.